**Q: We run Claude Code on Bedrock and pin Opus with `ANTHROPIC_DEFAULT_OPUS_MODEL`. After an update, the model picker shows older versions as well. Can we control what appears there?**

You can. The extra entries came with Claude Code 2.1.345 (December 10, 2026), which changed `/model` on Bedrock and Vertex to also list versions older than one pinned with a setting such as `ANTHROPIC_DEFAULT_OPUS_MODEL`. Pinning a version therefore doesn't keep the earlier ones out of the `/model` list on those two providers. To decide for yourself which models are offered, use `modelPicker` to set your own list.